Claude Marketplace has a page titled "Agents and products" that lists Claude-powered software products built by Anthropic's partners. A customer has two ways to pay for them. The first is a Claude Marketplace purchase, in which an eligible organization puts a portion of its Anthropic commitment toward a participating partner's product. The second is linked billing, supported by some products, in which Anthropic bills the customer directly for the Claude usage inside the product.